**Our contracts person asked what agreement covers Resumable Messages before we turn it on. Is it a normal generally available feature?**

No, Resumable Messages on Claude Platform is a beta feature. You enable it with the beta header `resumption-2026-10-08`. It is provided under your existing agreement with Anthropic, such as the [Commercial Terms of Service](https://www.anthropic.com/legal/commercial-terms), together with the Beta Services section of the [Service Specific Terms](https://www.anthropic.com/legal/service-specific-terms). Those are the documents to forward to your colleague. The beta status applies to the refusal handling too, where a second model can take over a turn that Claude refused by using a resumption token. If a fallback happens, keep the `resumption-2026-10-08` header on the later requests as well.